A contractor named Tomasz is quoting a fixed-price internal tool for a client. The tool would look up tunnel certificates through the Claude API, and the client asks how stable that interface is and whether advance notice of changes is guaranteed.

Tomasz has to answer that it is not. The Tunnels API of the Claude API is in research preview, and it may change without a deprecation period, so he cannot promise that the current behavior will be kept available for a while after a change. He budgets maintenance time accordingly.

The preview status also affects his code. The Tunnels API requires a specific beta header, which he puts into his shared request helper so that no call omits it:

```
anthropic-beta: mcp-tunnels-2026-06-22
```

That covers calls such as `GET /v1/tunnels/{tunnel_id}/certificates/{certificate_id}`, which fetches a certificate by ID.